Which cloud storage can a platform's customer use when they want to hold the bucket for their Claude safety data? They can choose Google Cloud Storage or Amazon S3. Those are the services named for a customer's own bucket under Enterprise Frontier Safeguards (EFS), where the platform (the business serving that customer) sends the traffic through a workspace linked to the customer alone.